A product manager named Devon works at a company on Claude's Team plan. While setting up a workspace for a launch, he sees an unfamiliar switch on the creation screen and wonders whether it changes what he ends up with. He wants to share the result with two colleagues.

The switch is Project coordinator, and it decides which kind of Claude project gets made. On Team and Enterprise plans where an owner has turned on the new version of projects, which is in beta, users can create either a classic project or a new-version project. Turning Project coordinator off produces a classic one.

Devon should turn it off, because the new version of projects (beta) can't be shared. A classic project can be shared within his organization unless an admin has turned off project sharing.